Two researchers share a lab workstation running Claude Code. One is at a conference and gets an approval question on her phone about a script Claude wants to run. She types her yes, but her colleague at the desk had already denied it, and the script never ran.

That outcome is how permission relay works in Claude Code channels. A channel is an MCP server that carries events between outside systems and a session, and relay forwards tool-approval prompts through it. The local terminal dialog stays open for the whole exchange. If someone at the terminal answers before the remote verdict arrives, Claude Code applies the terminal answer and drops the pending remote request.

Channels are in research preview, and organizations on Team and Enterprise plans must explicitly enable them.